**Design note: ending sessions in self-hosted Claude Managed Agents**

**Decision.** Our service archives a finished session before it deletes it.

**Reason.** A sandbox can hold changes to memory stores that it hasn't saved yet. Deleting the session discards those changes. Archiving first leaves the sandbox time to save them.

**Effect on files.** Each session's files live in a volume, and removing the volume removes every file in it. On Docker Compose, the stack follows this schedule:

| State of the session | When the volume goes |
| --- | --- |
| Archived | Within about 1 hour |
| Deleted | Within about 2 hours |
| Idle, no tool call pending | 7 days after the last turn |
| Ended by a failure, even if archived | 7 days after the last turn |
| Waiting on our client or a worker for a tool call answer | Kept while the wait lasts |

Because archiving starts a short clock, we retrieve any output that we want before archiving.

On Kubernetes, the rule is different. A volume stays until its session ends or goes past an idle limit, and we set that limit ourselves.

**Disk risk on Docker Compose.** Failed sessions hold their volumes for a week, and sessions with an unanswered tool call hold them for as long as they wait. Volumes are uncapped in size and share a disk with the database, which can stop if the disk fills. We monitor the disk, inspect per-volume sizes with `docker system df -v`, and free space when little remains.